**In my Terraform experience, dropping an optional argument puts it back to its default. Does that hold for the multiagent settings on a Claude Managed Agents agent?**

It doesn't hold here. With the Anthropic Terraform provider, removing `subagents`, `workflows` or `advisor` from the agent's `multiagent_20261001` object leaves that setting untouched, because the agent keeps the value that it has. An agent with subagents enabled still has them enabled after you delete those lines.

Switching a setting off takes an explicit `disabled = {}` inside it:

```hcl
multiagent = {
  multiagent_20261001 = {
    subagents = { disabled = {} }
  }
}
```

The same form works for `workflows` and `advisor`. This applies to `anthropic_beta_agent`, which calls a beta API.